**Writing good one-off recap prompts for Claude Tag**

One-off Claude Tag recap prompts, the Slack messages that ask @Claude for a single summary, work well when they bound the work. There are three kinds of bound: a time window, one thread, or a grouping. With a bound in place, the summary comes back in a shape you can check. The prompts below show each kind in order:

```text
@Claude catch me up on this channel since Monday.
@Claude what got decided in this thread, and what's still open?
@Claude summarize what I missed last week, grouped by topic.
```